**Why `ALL_PROXY` alone doesn't satisfy the runner's startup check**

A proxy URL placed only in `ALL_PROXY` won't let a Claude Code self-hosted runner start once a proxy-authorization flag is in use, because the runner ignores that variable in its check. Those flags, `--proxy-authorization-command` and `--proxy-authorization-file`, require Claude Code v2.1.238 or later and supply a `Proxy-Authorization` header to an egress proxy. The runner needs a URL beginning with `http://` or `https://`, and it looks for one in `HTTPS_PROXY` or `HTTP_PROXY`, in either upper or lower case. This applies to self-hosted environments, a public beta for Team and Enterprise plans.